A game studio's build tool hands each agent job to its own container, then the dispatcher finishes its loop while those containers are still testing levels. The developer wants the containers, and not the dispatcher, to decide when a job is over.

The studio uses Claude Managed Agents in a self-hosted environment, and its dispatcher iterates over the Python SDK's work poller, which yields claimed work items. The poller's `auto_stop` option posts a stop signal after the iterator exits. When the launched per-session container owns the stop call, the option should be `False`:

```python
async for work in client.beta.environments.work.poller(
    environment_id=environment_id,
    environment_key=environment_key,
    auto_stop=False,
):
    ...  # launch a container that makes the stop call
```

A container running the SDK worker's `handle_item()` is such a case, because `handle_item` force-stops the item itself. TypeScript spells the setting `autoStop: false`, and Go uses `AutoStop: param.NewOpt(false)`.